"Ask every time" is the default permission mode for saved logins, the beta feature that lets Claude sign in to websites for you and is rolling out gradually on Pro, Max, and Ultra plans in the US. In this mode you approve each sign-in with your passkey. The stored password is encrypted and locked with that passkey. Scheduled tasks need your approval to sign in each time. If you lose the passkey, you must enter the password again.